The `anthropic-version` and `anthropic-beta` headers go on every cURL request to the Admin API for customer-owned storage on Amazon S3, a feature of the Enterprise Frontier Safeguards (EFS) beta. Their values are `2026-10-21` and `efs-2026-10-01`. The access token, read for example from `$ANTHROPIC_AUTH_TOKEN`, travels in the `authorization: Bearer` header:

```
anthropic-version: 2026-10-21
anthropic-beta: efs-2026-10-01
authorization: Bearer $ANTHROPIC_AUTH_TOKEN
```